Fatima inherited a C# MCP server that is already on NuGet. Her manager asked her to get it listed, and she is hunting through project settings for some field that would prove the package belongs to her team.

The proof lives in the README. To verify a NuGet package, the MCP Registry (currently in preview) looks there for a string shaped like `mcp-name: $SERVER_NAME`. Fatima can tuck it into an HTML comment so it stays out of sight:

```markdown
# Azure DevOps MCP Server

This MCP server manages Azure DevOps work items and pipelines.

<!-- mcp-name: io.github.username/azure-devops-mcp -->
```

Whatever follows `mcp-name:` MUST equal the server name in `server.json`, in this case `io.github.username/azure-devops-mcp`. The NuGet package ID `Username.AzureDevOpsMcp` is the `identifier` in `server.json` and does not go in this string.